Someone reviewing a Claude app eval made with `/claude-api build-eval` sees a refusal column in the report's full viewer and the same column in hillclimb's status table, but no format-adherence column in either. The explanation is the selection made during setup: refusals were picked as a side-channel metric (a per-case measurement other than output quality) and format adherence was not. Picked metrics are displayed in both places and unpicked ones are left out, according to `perf_fields` in `_state.json`.